**Editor diffs and VS Code errors for terminal users of Claude Code**

People who work with Claude Code in a terminal can still have diffs shown in the VS Code editor, and can let Claude read the errors and warnings that VS Code reports. Both behaviors apply while the Claude Code CLI is connected to the Claude Code VS Code extension. That link runs through a local MCP server named `ide`, which the extension runs and which you don't configure.